One MCP (Model Context Protocol) server may be offered both as a hosted endpoint and as an installable package. A single listing in the MCP Registry, currently in preview, can cover both forms, so the publisher does not have to choose between them. An email integration server, for instance, can point to `https://email.example.com/mcp` and to the npm package `@example/email-integration-mcp` from the same `server.json`. This works because the file accepts the `remotes` property and the `packages` property side by side.